`plugin_installation_preference_updated` and `marketplace_updated` cover different levels of plugin access control on the Compliance API Activity Feed in Claude Enterprise. The former is emitted when a plugin's installation setting, which determines who can use the plugin, is set or removed. The latter is emitted once when a marketplace's default installation setting changes. That default change produces no per-plugin events, although each plugin inheriting the default ends up with a new organization-wide value.